**My dream says `running` but `outputs` is empty. Bug?**

Probably just timing. In Claude Managed Agents, a dream (research preview) is an asynchronous job that reads a memory store and past sessions and writes a separate output memory store. The ID of that output store shows up in the dream's `outputs` array, spelled `Outputs` in the C# and Go SDKs, shortly after the status becomes `running`. The workflow has to clone the input store first, and the ID appears once that is done. During that short window a `running` dream can report an empty array. Code that reads the first element as soon as it sees `running` should handle the empty case and check again.